Lucía, a freelance designer who also codes, asks Claude Code on her Mac to find an old config file somewhere in her home folder. macOS keeps popping up prompts about whether to let it "access data from other apps", and she'd like fewer of them.

Claude Code 2.1.346 improved home-folder searches on macOS to cause fewer of these prompts. Claude's built-in `rg`, the search tool it uses, now skips two folders:

```
~/Library/Containers
~/Library/Group Containers
```

Updating to 2.1.346 or later gives her this behavior. The stated aim is fewer prompts, so some may still appear. Because the built-in `rg` passes over those two folders in a home-folder search, a file stored inside either one won't turn up that way.